Moving to a newer Claude model broke one check in a city guide app. The app gives Claude a tool for looking up venues, and it skips repeat lookups by comparing the serialized tool input with text saved from earlier calls. Entries such as "Café Zürich" and "bar/restaurant" stopped matching, although the values look the same on screen.

The cause is JSON escaping, the way that certain characters are written inside serialized JSON. Unicode and forward-slash escaping in tool inputs differs between Claude model versions, so a string comparison on tool inputs can fail with newer models.

The fix on the Claude API is to parse the input and compare the parsed values. In Python:

```python
import json

same = json.loads(saved_text) == json.loads(new_text)
```

JavaScript code uses `JSON.parse()` for the parsing. Raw string matching on serialized tool input should never be used.